"The litigation hold issued [date] regarding [matter] is released effective [date]. Normal retention resumes." That formal one-paragraph text is saved as `legal-hold-release.docx` in the matter's folder, alongside a new `history.md` entry and a `released:` date in `_log.yaml`. Producing it requires a release date, confirmed release authority (usually the signer or general counsel), and a decision on what happens to the held material: normal retention, preservation for a defined period, or transfer to archive. The legal-hold skill does this in its `--release` mode, within the litigation-legal plugin of Anthropic's claude-for-legal repository.